# Review comments on a team runbook for Claude Code's /ship

The draft under review describes a watch, meaning Claude's continuing work on a pull request after `/ship` has reviewed it:

```text
1. Run /ship. In VS Code, pick "Allow, and don't ask again" (this can't be undone).
2. Paste the "ask me first" message. This blocks all pushes.
3. Check out your next branch in the same folder and keep coding.
4. Uncommitted edits are safe, since Claude never touches them.
```

**Line 1.** The choice is reversible. It continues like **Allow** and stores a `Ship` allow rule for the repository in the developer's user settings. Deleting the `Ship` rule in `/permissions` restores the question. Please add that VS Code can show the option and that it needs Claude Code v2.1.347 or later.

**Line 2.** The message asks Claude to hold back, and Claude Code doesn't enforce it. Say that it should be sent while the review is running, and quote it:

```text
From now on, don't push code changes or reply to reviewers without asking me first. Show me the review findings and wait.
```

**Line 3.** Checking out another branch ends the watch. The pull request's branch has to remain checked out, the session open, and the computer awake. Since Claude edits files in that same checkout, the next change belongs in a different folder, such as a second clone, with its own Claude Code session.

**Line 4.** This overstates the protection. Claude can edit a file that the developer has in progress, and it can commit that file. The actual rule is narrower: when Claude acts with no message from the developer, Claude Code refuses `git stash`, `git reset`, `git checkout`, `git add -A`, and `git commit -a`.